**Q: Can someone give me an actual prompt to paste into Claude Cowork for a meeting I have tomorrow?**

Here is one that works, with the account folder set as your working folder in Cowork's chat bar:

```
I'm meeting Northwind tomorrow. From the Salesforce record, the last three Gong transcripts, and the mutual action plan, write the prep sheet: where the deal is, what they care about, the two or three asks I should make on this call, and the likely objections with our response.
```

Swap Northwind for your account. The prompt names three sources for Claude to draw on and four things the sheet should contain. It doesn't depend on the Sales plugin, so you can use it whether or not `/call-prep` is available to you.